Step 0 of the `research-start` skill, in Anthropic's legal-clinic plugin, tells Claude to read the clinic's own seed documents before it builds a research roadmap. Seed documents are files that the supervising attorney uploaded at cold-start: the handbook, filing guides, local court rules, intake forms, example case files and prior memos. The skill says that they are pre-vetted and jurisdiction-specific, and that they will beat any Westlaw query in the first 20 minutes of a student's research.